# Code review: a key check that trusts the HTTP status

A teammate submitted this shell script, which calls the Claude API's Validate External Key endpoint to test an External Key config against the company's KMS (key management service):

```bash
code=$(curl -s -o /dev/null -w '%{http_code}' \
    https://api.anthropic.com/v1/organizations/external_keys/$EXTERNAL_KEY_ID/validate \
    -X POST \
    -H 'Content-Length: 0' \
    -H 'anthropic-version: 2026-10-21' \
    -H "Authorization: Bearer $ANTHROPIC_API_KEY")
[ "$code" = "200" ] && echo "key OK"
```

**Blocking issue: a 200 does not prove that the key works.** The script discards the body, and the body holds the verdict. A validation that failed can arrive with HTTP 200, for example:

```json
{
  "error": "error",
  "status": "failure",
  "type": "external_key_validation"
}
```

Given that response, the script prints "key OK" for a key that failed validation.

**Requested change: branch on `status`.** Keep the body and parse it. Only `"success"` shows that Anthropic's encrypt/decrypt roundtrip against the KMS key went through. The other value, `"failure"`, covers both a failed roundtrip and one that timed out, so the script should print the `error` message in that case.

**Second request: report HTTP errors too.** At present, a non-200 reply produces no output. Besides the general HTTP errors that any Claude API method can return, this endpoint can answer with status 403 and the code `sandbox_egress_restricted`. That code sits at `error.details.error_code` in the response body, so the script should log that value along with the HTTP status.